**Moving every member to one seat tier: how the change is logged**

Before an organization-wide seat assignment, members may have been on different tiers, so the Compliance API record of that event leaves `previous_value` unpopulated. What the record does provide is the tier that everyone received, in `current_value`, and a count of members whose tier changed, in `member_count`. In the output of `GET /v1/compliance/activities`, this is an entry in a `claude_organization_settings_updated` activity's `updates`, with the type `members_bulk_seat_tier_assignment`.